Code that handles a failed RBAC Group deletion in the Claude API has two kinds of failure to expect. One kind is the set of general HTTP errors that any method may return. The other is a set of codes particular to `DELETE /v1/organizations/rbac_groups/{rbac_group_id}`, the beta Delete RBAC Group endpoint for Claude Enterprise organizations, for example `sandbox_egress_restricted`. To read one of those endpoint-specific codes, look in the response body at `error.details.error_code`.